**Input price of Claude Haiku 5.5**

Input tokens on Claude Haiku 5.5 are billed at one of two base rates. For prompts up to 100,000 tokens, the price is $0.10 per million tokens (MTok). For prompts over 100,000 tokens, it is $0.50 per million tokens. A prompt of exactly 100,000 tokens still falls under the $0.10 rate, since the higher price begins only above that length.